Rebuilding the model and prompt configuration on every run is how the Claude Agent SDK works, through a Python `ClaudeAgentOptions` object or a TypeScript `options` object:

```python
from claude_agent_sdk import ClaudeAgentOptions

options = ClaudeAgentOptions(
    model="claude-opus-5-6",
    system_prompt="You are a concise weather assistant.",
)
```

After a move to Claude Managed Agents (beta), that per-run step disappears. The configuration becomes a stored, versioned agent on the server, produced by one request to `POST /v1/agents`. Python code issues that request with `client.beta.agents.create(...)`, and the CLI issues it with `ant beta:agents create`.